A vineyard's harvest-tracking tool is built on Claude Platform on AWS, and its developer is about to create an agent that will write picking schedules unattended every dawn. She has the Claude Console open and plans to sort out AWS access afterward.

That order does not work for scheduled deployments, the beta Managed Agents feature that starts sessions on a cron schedule. On Claude Platform on AWS, each run creates its session as an IAM role in her AWS account. The role is named in the agent's `execution_identity` field, set to a value of this shape:

```json
{"type": "aws_role", "role_arn": "arn:aws:iam::123456789012:role/example-role"}
```

Three conditions apply. The role can be set only when the agent is created. It cannot be set in the Claude Console. It must be in the same AWS account. She therefore needs the role's ARN first, and creates the agent outside the Console with that field included.